**Q: My app is C# WinForms. I assumed the Zoom Video SDK for Windows was a .NET library that my form code could use as is. Is that how it works?**

No. The Zoom Video SDK for Windows is native C++, shipped as `videosdk.dll`. According to the UI Integration Guide for Zoom Video SDK Windows, in the partner-built Zoom plugin of the anthropics/knowledge-work-plugins repository, a C# WinForms app requires a C++/CLI bridge to reach it. That bridge is a wrapper layer that sits between your C# code and the native SDK.

Direct use applies to Win32 apps written in C++. Because the app and the SDK are both native C++, a Win32 dialog talks to `videosdk.dll` with no wrapper in between.